**Annotated prompt: quotes first, diagnostic information second**

This walk-through reads one prompt for current Claude models (including Claude 4.6 and later, and Claude Haiku 4.5) from top to bottom. The double-brace placeholders stand for file contents.

```xml
You are an AI physician's assistant. Your task is to help doctors diagnose possible patient illnesses.

<documents>
  <document index="1">
    <source>patient_symptoms.txt</source>
    <document_content>
      {{PATIENT_SYMPTOMS}}
    </document_content>
  </document>
  <document index="2">
    <source>patient_records.txt</source>
    <document_content>
      {{PATIENT_RECORDS}}
    </document_content>
  </document>
  <document index="3">
    <source>patient01_appt_history.txt</source>
    <document_content>
      {{PATIENT01_APPOINTMENT_HISTORY}}
    </document_content>
  </document>
</documents>

Find quotes from the patient records and appointment history that are relevant to diagnosing the patient's reported symptoms. Place these in <quotes> tags. Then, based on these quotes, list all information that would help the doctor diagnose the patient's symptoms. Place your diagnostic information in <info> tags.
```

**The opening line** casts Claude as an AI physician's assistant and states whom it helps.

**The document block** holds three indexed files: the symptoms, the records and the appointment history. Its tags nest because the content has a natural hierarchy, with a collection of documents on the outside and each document's name and text on the inside. The names describe what they contain, and the same names should be reused in the application's other prompts.

**The closing request** has two stages in a fixed order. Claude first collects passages from the records and the appointment history that bear on the reported symptoms and places them in `<quotes>`. It then lists helpful diagnostic information, based on those passages, in `<info>`.

The technique behind that order is called grounding in quotes. On long document tasks, extracting the relevant parts before performing the task helps Claude attend to the pertinent material and set the rest aside.